Marta is the only engineer awake when a release goes wrong, and she has a dozen dashboards open with no idea where to begin or when to stop digging.

Anthropic's On-Call Kit gives an order in its deploy-rollout triage reference, an example playbook whose content is fictional and meant to be replaced. There are five first checks:

1. Build the timeline of what changed before the symptom began.
2. Check whether the deploy pipeline itself is healthy.
3. Look at what the receiver sees, when one system stopped talking to another.
4. Check whether a manual fix vanished because deployment automation re-applied its template.
5. Read one representative failure in full, not its summary line.

The checks run in that order, and Marta stops as soon as the timeline explains the symptom. She does not need to finish all five if an earlier one accounts for what happened.